A script that pages through an RBAC Group's members needs to know whether further results remain after the page it just received. The Claude API's beta List RBAC Group Members endpoint, usable only by Claude Enterprise organizations, answers this with a true-or-false value in each response, which reports if more results exist in the requested page direction. That boolean is named `has_more`, and it appears next to `data` and `next_page`.